**Choosing a feature for many lookups, bulky results or iterative search**

An agent that must look up 20 records or check 50 endpoints repeats similar operations over many items. Another agent may pull a large server log when only the error lines matter, so the output can be reduced before Claude's context receives it. A third spends most of its effort querying repeatedly and filtering what a search returns. All three patterns are a strong match for programmatic tool calling on the Claude API, where Claude writes code that invokes the tools through the code execution tool (`code_execution_20260120` or newer).